# Troubleshooting: Claude Code doesn't suggest a marketplace plugin

**Symptom:** a plugin's entry in `marketplace.json` has a `relevance` block, which lists the session signals that should trigger a suggestion, yet a user in the terminal sees nothing.

**The marketplace isn't allowlisted.** Check managed settings for the marketplace's name in `pluginSuggestionMarketplaces`. Until an administrator adds it, the terminal shows no suggestions from that marketplace, whatever its `relevance` blocks declare.

**This machine has no matching registration.** An allowlisted marketplace produces no suggestions on a machine where it isn't registered. The same happens when the allowlisted name is registered from a different source. Claude Code makes this check so that an unrelated source can't take an allowlisted name and have its plugins suggested across the organization.

**The `cli` signal never saw the command.** For each shell command Claude runs, Claude Code records a single name: the first token after any leading environment variable assignments and `sudo`. Only the leading command of a compound command counts. If Claude ran `cd infra && terraform plan`, the recorded name is `cd`, and `"cli": ["terraform"]` doesn't match on that command.

**A frequency limit applies.** The spinner tip and the session-start notification together show a plugin at most once every three sessions. The notification ends for good once both have shown the plugin two times in total, and neither returns after the plugin is installed.

**The Discover pin was already used.** The `/plugin` Discover tab pins a matching plugin to the top only on the first opening while its signals match. Claude Code notes this in `~/.claude.json`, and later openings of `/plugin` on that machine list the plugin in normal order.